**Q: Splitting work between our deploy pipeline and our backend service. Which Claude Managed Agents resources go where?**

Divide them by how often they change. Agents (persisted, versioned configurations holding the model, system prompt and tools) and environments (templates for container provisioning) are relatively static. They form the control plane, which you manage with the `ant` CLI: keep them as version-controlled files and sync them with `ant apply`, from CI or by hand.

Sessions, the stateful interactions with an agent, are dynamic. They form the data plane, which your backend drives through the SDK. In Python, where the call is under `client.beta`:

```python
session = client.beta.sessions.create(
    agent=AGENT_ID,
    environment_id=ENVIRONMENT_ID,
)
```

The pipeline therefore owns the agent and environment definitions, and the service only references their IDs.